**Dropped connections on Windows hosts in Claude Desktop SSH remote sessions**

If the Claude Code engine on a Windows host doesn't outlast a dropped connection, check which SSH server the host runs. Claude Desktop SSH remote sessions run that engine on the host, and on Windows it fails to survive a lost connection under SSH servers other than Microsoft's. An administrator who prepares Windows hosts should therefore set them up with Microsoft's OpenSSH Server before users connect.